A snapshot is what Claude creates when a user shares a chat with specific people on claude.ai: the chat as it stands at the moment of sharing. Invited people see every message up to that point, including artifacts, along with the name of the person who shared it. Files attached to the chat are left out, unless the sharing was done within the sharer's organization. Raw data from connectors or MCP tool calls is also hidden, so recipients see only Claude's final responses.